# Briefing: The Guides Behind the Zoom Plugin's Windows Video SDK Skill

The partner-built Zoom plugin, in the anthropics/knowledge-work-plugins repository, is a Claude plugin for planning, building and debugging Zoom integrations. Its `video-sdk/windows` skill covers the C++ Zoom Video SDK for Windows and links to a library of guides.

**Example guides.** There are ten. For getting connected, one shows JWT auth plus session join. For display, one covers Canvas API video rendering and another covers screen share subscription, which the skill flags as different from video. Two deal with capture: raw video as YUV420 frames and raw audio as PCM. Two deal with injection: sending raw video acts as a virtual camera, and sending raw audio acts as a virtual mic. The remaining three handle cloud recording control, custom messaging over the command channel, and live transcription or captions.

**Interop guide.** Developers bridging native code to .NET get 8 C++/CLI wrapper patterns, presented as valid for any native library. The first two set up the basic wrapper structure and hide native types behind opaque `void*` pointers. Pattern 3 carries native-to-managed events with `gcroot`, and pattern 4 handles cleanup through a destructor and finalizer (`IDisposable`). Patterns 5 and 6 convert data: strings between `String^` and `wstring`/`string`, and arrays or buffers with `pin_ptr` and `Marshal::Copy`. Pattern 7 marshals work to the UI thread, and pattern 8 uses `LockBits` for fast image conversion.

**Troubleshooting.** The Windows message loop guide is marked critical because it explains why callbacks don't fire. The skill also traces frozen video to unprocessed Windows messages, fixed by adding a message pump to the main loop.